Signing in by email link or social login counts as an action on a member's account in the Compliance API Activity Feed, whereas signing in with SSO (`sso_login_*`) does not. The two account-level sign-in types are `magic_link_login_succeeded` and `social_login_succeeded`. Signing out (`user_logged_out`) and deleting the account (`account_deleted`) are account-level too. Trusted device events use `trusted_device_enrolled`, `trusted_device_credential_rotated`, and `trusted_device_revoked`, and step-up verification uses `step_up_authentication_succeeded`, `step_up_authentication_failed`, and `step_up_credential_enrolled`. Changes to personal settings appear as `claude_user_settings_updated`, which is account-level unless the entry has an `organization_id`, in which case that organization owns it.